Code completions, real-time content moderation and chatbots were the use cases Anthropic named on December 3, 2024 when describing where a faster model would fit best. It gave them as points along a range and called one option "the ideal choice" for that range, on the strength of inference up to 60% faster. That option was Claude 3.5 Haiku with latency optimization enabled, powered by AWS Trainium2 and offered in public preview through Amazon Bedrock.